**Recommended approach when a conversation nears the token ceiling on the Claude API?**

Use server-side compaction. It is the primary strategy for context management in long-running conversations and agentic workflows on the Claude API. The ceiling you're running into is the context window, meaning all the text the model can reference for a response, the response included. In standard API requests, earlier turns are preserved completely and pile up in that window, so a conversation that keeps growing will eventually approach the limit. A support chat that continues across many exchanges and an agent that works through a long series of steps both fit this pattern, and compaction is the first option to reach for in either one.